Lift operators at a ski resort ask a tablet assistant about opening checklists, and supervisors complain that they can't tell which step an answer refers to. Darius built the assistant on Microsoft Foundry and streams its replies word by word. He would rather not switch platforms to fix this.

He can stay. Citations return the exact document passages that support Claude's claims, and on Microsoft Foundry they are available through the Messages API with all models. Darius includes the checklist as a document block:

```json
{
  "type": "document",
  "source": {
    "type": "text",
    "media_type": "text/plain",
    "data": "Clear ice from the ramp. Test the stop button before loading."
  },
  "title": "Opening Checklist",
  "citations": {"enabled": true}
}
```

In a streamed response, citations arrive as a `citations_delta` delta type inside `content_block_delta` events. Each delta holds a single citation, which his code appends to the `citations` list of the current `text` block and shows beside the answer.